Data health is one of the feature groups in the Dext connector for Claude, which serves accounting and bookkeeping firms. It does three things: it surfaces active insights by severity, it reviews workflow checks, and it verifies that critical accounts are configured correctly before the firm files. The marketplace listing names those critical accounts as PAYE, dividends, DLA and entertainment.